The `env` key in Claude Code's project settings (`.claude/settings.json`) and local settings (`.claude/settings.local.json`) can't set variables that a checked-out repository shouldn't control. Claude Code drops each such variable and logs a warning, which is visible when you run `claude --debug`. A few values that turn telemetry off are the exception and still apply. To set one of the restricted variables, use your shell, your user settings (`~/.claude/settings.json`), or managed settings.